**Q: If our ad only hints at something and never says it outright, we don't have to back it up, correct?**

That belief conflicts with Anthropic's marketing-claims-review skill, part of the product-legal plugin in the claude-for-legal repository. The skill has a category for this, implied claims: things the copy does not state outright but that a reasonable reader infers. It warns that implied claims often carry the same substantiation burden as express ones.

The word "often" matters. The skill does not lay down a universal rule, and it instructs Claude to research how the applicable advertising regime treats implied claims.